**Freezing the whole dependency tree of a server**

An honest author's server can still be compromised through one of the packages it depends on. Fixing the server's own version number does not necessarily prevent this: with a launcher such as `npx` or `uvx`, only the top-level package is held in place, while everything beneath it is usually resolved anew when you install. To lock every dependency of a local Model Context Protocol (MCP) server along with the server itself, pin its container image by digest, written like this:

```
image@sha256:...
```